**Q: We never set `isDesktopExtensionEnabled` in Claude Desktop, so MCP bundles packed inside plugins stay off, right?**

No, leaving it unset isn't enough. As of Claude Desktop v20.10192.0 (2026-12-29), where tasks run on the user's computer, keeping off the MCP bundles that plugins pack required one of two explicit managed settings:

- `isDesktopExtensionEnabled` set to `false`, or
- `isDesktopExtensionSignatureRequired` set to `true`.

Either one keeps those plugin-packed bundles off, and that includes signed ones. Despite its name, `isDesktopExtensionSignatureRequired` set to `true` doesn't let a signed bundle from a plugin through.

This rule holds only where tasks run on the user's computer. Elsewhere, a different key, `isLocalDevMcpEnabled`, decides.